Contribution metrics are a Claude Code feature that Anthropic introduced in public beta on January 29, 2026. The feature lets engineering teams measure how Claude Code, Anthropic's coding tool, affects their team's velocity. It does this by tracking two kinds of output produced with Claude's help: pull requests (PRs) shipped and code committed.